**What can I put inside the static_bearer part of a vault credential in the Anthropic Terraform provider?**

The `auth.static_bearer` block of the `anthropic_beta_vault_credential` resource accepts three arguments, and the schema lists all of them as optional. `mcp_server_url` gives the URL of the MCP server that the credential authenticates against. `token_wo` carries the bearer token itself as a write-only value. `token_wo_version` is a number you change to tell Terraform that the token has changed. A configuration using all three looks like this:

```terraform
resource "anthropic_beta_vault_credential" "example_beta_vault_credential" {
  vault_id = anthropic_beta_vault.example_beta_vault.id
  auth = {
    static_bearer = {
      token_wo         = "bearer_exampletoken"
      token_wo_version = 1
      mcp_server_url   = "https://example-server.modelcontextprotocol.io/sse"
    }
  }
}
```

The provider is in public beta, so breaking changes may require updates to your configuration.